Requests for new online events reach a campaign coordinator at a trade association several times a month. For each one she repeats the same setup steps by hand in several different tools, and she wonders whether the whole chain could run without her copying details between them.

Anthropic's on-demand webinar "Claude for Marketing Ops and Analytics" addresses that kind of problem. Its speakers, Annabel Custer and Ian Chan of Anthropic's marketing team, walk through their campaign ops intake process, a fully automated workflow built with Claude Cowork. Their example is a webinar build that completes steps across multiple systems, using systems like Slack, Salesforce, HubSpot and Goldcast. Learning how to build this campaign intake process is one of the webinar's stated goals, alongside a weekly metrics report.